**Is there a separate IAM permission for memories?**

No permission on Claude Models on Google Cloud (Anthropic managed) is named after memories or memory versions; the memory store permissions cover them. Adding a memory with `POST /v1/memory_stores/{memory_store_id}/memories` is checked against `memoryStores.update`, not `memoryStores.create`. Editing one with `POST` on `/v1/memory_stores/{memory_store_id}/memories/{memory_id}`, or removing it with `DELETE` on that path, also needs `memoryStores.update`. Viewing a store, the memories inside it or their version history needs `memoryStores.get`.